**Q: How is legacy memory data stored for Team and Enterprise organizations, and what happens to it when chats expire?**

Claude's legacy memory experience handles two kinds of data. Chat summaries are stored alongside conversation data and follow your organization's existing data retention policies. When a conversation is deleted, its summary is deleted too.

The memory synthesis, which gathers key insights across a user's chat history, is stored with encryption at rest and is tied to the underlying conversations. It updates accordingly as conversations are deleted or, on Enterprise plans, as they expire under a custom data retention period. This describes the legacy experience, which only a small number of Team and Enterprise organizations still use.